**A teammate described Delete project as a full purge of every session. Accurate?**

That overstates it. For a project in the new projects experience, the Claude Enterprise Compliance API's Delete project endpoint deletes the project along with its remote sessions, and a running session stops, but there are two exceptions. Some of the project's remote sessions can remain after the call. Sessions that date from before the project was upgraded from a classic project can remain too, even though the API lists them under the new project until the delete. A 200 response tells you that the project is gone, not that each of its sessions went with it.